Long-horizon autonomy is one of the areas where Claude Fable 5 outperforms Claude Opus 4.8. The term covers a model's ability to keep producing useful output over an extended period. Claude Fable 5 completes goal-directed runs that last multiple days, and it shows strong instruction retention, meaning it keeps hold of what it was told throughout long, complex tasks.